On a Friday evening, an on-call engineer at a telecom company notices that the bucket receiving data from the internal network-troubleshooting assistant has stopped working. His first thought is to leave the repair until Monday and let the missing data catch up afterward.

For a workspace using Enterprise Frontier Safeguards (EFS), in beta on Claude Platform on AWS, waiting that long risks losing data. EFS sends data to customer-owned storage, which is your own bucket, and Anthropic can't write to that bucket while it is failing. About 1 day after the data was sent, Anthropic deletes whatever it hasn't recovered. Data sent on Friday evening could therefore be gone well before Monday.

The right step is to tell the Anthropic account team as soon as the failure is noticed. A runbook for the assistant should list that contact and the roughly 1-day window next to the bucket's details.